**One agent file for five sandbox providers in claude-quickstarts**

Anthropic's GitHub repository anthropics/claude-quickstarts includes self-hosted sandbox examples for five webhook-started providers, kept in the directories cloudflare-containers/, cloudflare-worker/, daytona/, modal/ and vercel/. All five run the same demo agent, which is declared once, in managed-agents/self-hosted-sandboxes/webhook-demo/agents/webhook-demo.md.

The file has two parts. At the top is the frontmatter, a block of settings between `---` lines. Below it is ordinary prose. The `ant apply` command of the `ant` CLI treats the parts differently: the frontmatter is sent as the agent's configuration, and the prose is sent as its system prompt. The command then writes the agent's ID and version into claude-lock.json.

Three frontmatter fields identify the agent:

```yaml
name: Self-hosted sandbox demo (webhook providers)
description: A general assistant whose tools run in a sandbox you host on a cloud provider
model: claude-opus-5-5
```

The description matches what the system prompt tells the model about its situation. The prompt opens with these lines:

```
You are a demo assistant whose tools run in a self-hosted sandbox: a fresh
per-session sandbox on the user's own cloud provider. Your working tree is
/workspace.
```

The model, claude-opus-5-5, is therefore told three things: it is a demo assistant, each session gets a new sandbox on the user's own cloud provider, and its working tree is /workspace. The prompt names no particular provider, and the same text applies whichever of the five the user deploys. The agent is paired with a shared self-hosted environment, declared in environments/webhook-demo.yaml, which is a work queue that the deployed provider drains.